A classroom aide heading to the photocopier looks through the materials for a first-grade listening lesson and finds no handout for the children. Nothing has necessarily gone missing. According to the English language arts reference of Anthropic's `k12-lesson-plan-creation` skill (GitHub repository anthropics/k12-teacher-skills), a K-2 phonemic-awareness or oral-language lesson often has no `student_materials` document, the file of pages for students. The reason is that students hold response cards or nothing at all.

The lessons concerned are those on RF.*.2 standards, RF.*.3 phonics warm-ups and listening comprehension. The word is "often", so some such lessons may still include student pages. When the document is left out, the skill tells Claude to say so in two places: the lesson plan's Materials line and its message to the teacher. The aide can check the Materials line to confirm.